# A look-alike host that ends with the right letters

A youth soccer league's agent should visit only approved sites. The developer tests hosts with a bare "ends with" comparison and realizes that `notexample.com` would pass as `example.com`.

The example allowlist for the browser toolset in Anthropic's Python and TypeScript SDKs (beta) handles that case, though it is not a production policy. A host passes only if it equals `example.com` or `iana.org`, or ends with a dot plus one of those names, and the scheme must be `http` or `https`. `about:blank`, in any letter case, is accepted before those checks:

```typescript
const ALLOWED_HOSTS = ["example.com", "iana.org"];
const SCHEME_PREFIX = /^[a-z][a-z0-9+.-]*:/i;

function isAllowed(url: string): boolean {
  if (url.toLowerCase() === "about:blank") {
    return true;
  }
  const withScheme = SCHEME_PREFIX.test(url) ? url : `https://${url}`;
  const parsed = URL.parse(withScheme.replaceAll("\\", "/"));
  const host = parsed?.hostname ?? "";
  const listed = ALLOWED_HOSTS.some((name) => host === name || host.endsWith(`.${name}`));
  return (parsed?.protocol === "http:" || parsed?.protocol === "https:") && listed;
}
```

So `www.example.com` passes and `notexample.com` is refused.